Requests sent by `/claude-api preserved-thinking-migration` are real. Both the test requests and the session replays go to the Messages API and are billed at the model's normal rates. Before any are sent, this subcommand of the `claude-api` skill in Claude Code states the cost and asks for your approval. Each replay asks for only a few output tokens and sets `tool_choice` to `none`, which means that no tool runs while your sessions are being replayed.